What has to be switched on so that Claude 4.6 and later models, Fable and Mythos among them, filter search results with code before those results enter the context window? In the Claude API, choosing a recent enough tool version is the only step. A beta header is unnecessary, and so is a separate declaration of the `code_execution` tool, because the capability is part of the web tools themselves and starts automatically. The feature is dynamic filtering, built into `web_search_20260209`, `web_fetch_20260209` and later versions such as these:

```json
[
  { "type": "web_search_20260318", "name": "web_search" },
  { "type": "web_fetch_20260318", "name": "web_fetch" }
]
```